**Q: I want to test my Zoom RTMS pipeline with mock media before pointing it at real meetings. What behavior should I be looking for?**

Look for three results in sequence. The quick probe checklist in the Zoom plugin's RTMS 5-Minute Preflight Runbook, from anthropics/knowledge-work-plugins, says mock or media probes should show the following. Media sent before the start event is rejected. The start event makes the pipeline active. Media sent after the start is accepted. The start event is one of the RTMS lifecycle events, `meeting.rtms_started`, `webinar.rtms_started` or `session.rtms_started`. If your mock media gets handled before that event, the runbook's diagnosis is that session gating is wrong, since processing should begin only once the lifecycle has started.